A research associate checking a finished report has dozens of pictures in front of her and wants to know which ones cannot be missing under any circumstances.

Task 5 (Report Assembly) of the initiating-coverage skill, in the equity-research plugin of Anthropic's anthropics/financial-services repository, makes four charts mandatory in the initiation report:

1. **Revenue by product**, as a stacked area chart
2. **Revenue by geography**, as a stacked bar chart
3. **DCF sensitivity**, as a heatmap, where DCF stands for discounted cash flow
4. **Valuation football field**, a chart that sets valuation ranges side by side

Including all four is one of the success criteria in the Task 5 reference. They belong among the 25-35 charts that the report embeds, so the associate should confirm that each one appears in the DOCX file itself.